**Planning a sprint to make our Claude Sonnet 5.5 agent stop losing its earlier thinking. How should we slice up the work?**

Slice it by cause, with one diff per cause. On Claude API models with preserved thinking, including Sonnet 5.5 and later, each `thinking` block's `signature` records the `system` prompt, `tools` and messages that came before it, so a harness that rewrites any of those invalidates the reasoning after the edit. For each cause you find, write a diff that addresses only that cause, measure it, and then keep it or revert it. Isolation buys two things. Backing out a bad change removes nothing else, and when a measurement improves, exactly one change could have produced the improvement.